**Checking eligibility before writing the automation**

A language school's only developer is tired of clicking through settings whenever a new class gets a Slack channel where students mention Claude. She wants a script that configures each channel and reports what is set.

The fitting tool is the Claude Tag API. It changes and audits the settings of Claude Tag (Claude working as a teammate in Slack) for channels and workspaces. Her first question should be about the school's account, because the API is in beta and available only to Claude Enterprise organizations. If the school isn't one, this API isn't open to it.

If it is, she needs three things:

- Claude Tag set up with at least one Slack workspace or Enterprise Grid.
- An Enterprise Admin API key with `read:claude_tag`, plus `write:claude_tag` for changes.
- The `experimental-claude-tag-2026-10-21` beta header on every request, which the SDK and the `ant` CLI send automatically.